**First week with this API. Claude's answer included a block that says `unavailable`, and I can't tell what I'm looking at.**

You're seeing an error from Claude's code execution tool. These errors are delivered inside the tool result block, in the spot where the normal result would be:

```json
{
  "type": "bash_code_execution_tool_result",
  "tool_use_id": "srvtoolu_01VfmxgZ46TiHbmXgy928hQR",
  "content": {
    "type": "bash_code_execution_tool_result_error",
    "error_code": "unavailable"
  }
}
```

The inner `type` marks it as an error, and `error_code` names the cause. In this case, `unavailable` says the tool is temporarily unavailable. Two other codes you may meet in the same position are `too_many_requests`, meaning the rate limit for tool usage was exceeded, and `invalid_tool_input`, meaning the tool received invalid parameters.